# Comparing Two Families of Managed Agents Credential Types

Two settings of a vault credential in the beta Claude API are each described by three types: a parameter type, a response type and an update type. One setting is the injection location, meaning the part of an outbound request in which a placeholder is replaced by the credential's secret value. The other is the MCP OAuth refresh token configuration.

| Role | Injection location | MCP OAuth refresh |
|---|---|---|
| Parameters | `BetaManagedAgentsInjectionLocationParams` | `BetaManagedAgentsMCPOAuthRefreshParams` |
| Response | `BetaManagedAgentsInjectionLocationResponse` | `BetaManagedAgentsMCPOAuthRefreshResponse` |
| Update | `BetaManagedAgentsInjectionLocationUpdateParams` | `BetaManagedAgentsMCPOAuthRefreshUpdateParams` |

**Injection location.** All three types have the same two boolean fields, `body` for the request body and `header` for request header values. They differ in purpose and in whether the fields are optional. The parameter type states where the secret may be substituted, and both of its booleans are optional. The response type reports where the secret is substituted, and its booleans are not marked optional. The update type changes the locations, again with two optional booleans, under two rules: an omitted location keeps its current setting, and at least one location must be enabled once the change is made.

**MCP OAuth refresh.** The parameter type carries OAuth refresh token parameters for creating a credential with refresh support. The response type is the refresh token configuration that comes back in credential responses. The update type holds the parameters for updating that configuration.